At a twelve-person startup, the CTO, Devraj, wants his developers to use only Sonnet and Haiku in Claude Code. Everyone authenticates through the Anthropic API, and he has spent twenty minutes clicking through the Claude Console looking for a switch that turns models off.

He won't find one, because the Claude Console has no model restriction control. Disabling models in an admin console is a Claude Enterprise feature. Organizations without that plan, including those whose members authenticate through the Anthropic API, put an `availableModels` allowlist in managed settings, the settings an admin delivers to users:

```json
{
  "availableModels": ["sonnet", "haiku"],
  "enforceAvailableModels": true
}
```

The first key restricts which named models developers can switch to. The second extends the allowlist to the Default option in the model picker, which the list alone can leave on the account's runtime default. Devraj should deploy both keys together.